**Q: My PI and I keep clashing over whether my project is worthwhile, and last year a referee seemed to be judging a completely different paper from the one I wrote. Does Anthropic's bio-research plugin have any explanation for this kind of thing?**

It does. The plugin's Optimization Function Selection skill, in the anthropics/knowledge-work-plugins repository, says that a common source of conflict between trainees and PIs (principal investigators), or between authors and referees, is a misunderstanding about which category a project falls under. Its main categories are basic science, technology development and invention, and each is evaluated by different metrics.

According to the skill, the root cause is often a failure to articulate evaluation criteria clearly.